**Reads against the Claude Tag API work fine, but my update fails with `api_key_scope_missing`. Why?**

Your key doesn't hold the scope that this endpoint requires. The Claude Tag API (beta, Claude Enterprise organizations only) uses `read:claude_tag` for reads and `write:claude_tag` for changes, and it returns this code with status `403` when the needed one is absent:

```text
the API key lacks the scope this request needs: `read:claude_tag` for a read, `write:claude_tag` for a change
```

Since your reads succeed and the update is a change, `write:claude_tag` is the scope you're missing. Switch to a key that carries the Claude Tag scopes your requests need.